**The 1σ and 3σ tiers and random noise**

The 1σ tier of the monitoring loop in Claude Academy's AI-native SDLC playbook only logs, and the 3σ tier holds Claude to gated routes. Here σ is a metric's standard deviation, and each tier marks a distance above the mean. Chance explains both limits. If a steady metric's readings follow a bell curve, about one in six lands above 1σ, one in 44 above 2σ and one in 740 above 3σ. With 720 hourly readings a month, that is about four a day, 16 a month and one a month respectively.